**Klue connector for Claude: which tools handle cards?**

The Klue connector in the Claude marketplace lists four tools whose names refer to cards directly, covering extraction, creation, updates and deletion. Two more tools share the `klue-cards_` prefix and are named for search and fetch:

```
klue-cards_extract_cards
klue-cards_create_card
klue-cards_update_card
klue-cards_delete_cards
klue-cards_search
klue-cards_fetch
```

Note that the extract and delete tools use the plural `cards`, while the create and update tools use the singular `card`. Battlecards have their own separately named tools under the same prefix, such as `klue-cards_create_battlecard`.